For a year, an insurance-claims summarizer gave satisfactory results on Claude Sonnet 4.6 with default settings. After switching to Claude Sonnet 5, the product manager asks whether the old quality is available for less, since nobody needed an improvement.

The answer lies in effort, the Claude Messages API control for how many tokens a response consumes. Both models default to `high`, so the old summarizer ran at that level. Claude Sonnet 5 at `medium` is comparable to Claude Sonnet 4.6 at `high`. That makes `medium` the cost-saving step down from the Claude Sonnet 5 default.

The Python SDK change is one argument:

```python
client = anthropic.Anthropic()

response = client.messages.create(
    model="claude-sonnet-5",
    max_tokens=4096,
    messages=[{"role": "user", "content": "Summarize this claim: a burst pipe damaged the kitchen floor."}],
    output_config={"effort": "medium"},
)
```

Leaving `output_config` out would keep the request at `high` on the Claude API.